**The number a customer sees on their copy of an invoice**

A customer's copy of an invoice shows the ledger number, not the identifier that Airwallex generates for itself (`INV-XXXX-0002` style). A payment reminder for an invoice drawn from Airwallex should therefore never present the Airwallex identifier as the invoice number. Anthropic's small-business plugin states this as a firm rule for Claude within its invoice-chase skill, which drafts reminders for overdue invoices.